**Q: Okay, so I built my request parameters in the Anthropic SDK for Java and called `.build()`. I figured that would fire it off to Claude, but where's my answer?**

Calling `.build()` gives you a `MessageCreateParams` object, and sending it is a separate step. Pass that object to `client.messages().create(...)`:

```java
AnthropicClient client = AnthropicOkHttpClient.fromEnv();

MessageCreateParams params = MessageCreateParams.builder()
    .maxTokens(1024L)
    .addUserMessage("Hello, Claude")
    .model(Model.CLAUDE_OPUS_5_6)
    .build();
Message message = client.messages().create(params);
```

The final line makes the request to the Claude API. It takes your `params` and returns a `Message`, a class from `com.anthropic.models.messages`. The client in this example is configured from the `ANTHROPIC_API_KEY` environment variable.